An operations analyst builds a table comparing the Claude configuration of several organizations and finds gaps: some rows exist for one organization and are simply absent for another. She suspects a bug in her parser.

The gaps can be normal. The Compliance API endpoint `GET /v1/compliance/organizations/{organization_id}/settings` returns the effective, enforced settings and leaves out those that the organization's administrators cannot change, for example ones controlled by Anthropic policy or not available to that organization. Her table should tolerate missing entries.

One group is the exception: settings that report a compliance arrangement with Anthropic, such as the HIPAA compliance and Access Transparency settings, which are always included. Each of these tells whether the arrangement is in place at the organization level. A retention setting on an individual workspace is not reflected in them.